Astronomers at an observatory started a side channel from their public #calibration channel in Slack. Claude follows #calibration's standing guidance there, yet the model picked for #calibration didn't carry over, and a developer suspects a bug.

Claude Tag calls the side channel a code channel: one started from another channel, its parent. While the parent is a public channel in the same workspace, it forms an inheritance level between the code channel and the workspace. Only the instructions and the environment (where sessions run) come from it. To use #calibration's model, set `model` on the code channel.

In the Claude Tag API (beta, Claude Enterprise organizations only), a read with `include_inherited=true` reports the parent's contribution in `sources` with the type `slack_parent_channel`.

Replies differ too. Under the `mention_only` reply mode, Claude in a code channel also replies to a person's messages that don't mention it.